Training has finished on a merged set of single-cell samples, and a core-facility analyst now has to check how well the samples were combined, group the cells, find the genes that distinguish the groups, and store everything for the requesting lab. The scvi-tools skill in Anthropic's bio-research plugin supplies an importable Python function for each of these jobs in `scripts/model_utils.py`.

To judge the merge, `evaluate_integration()` computes integration metrics. To group and visualize cells, `quick_clustering()` runs three steps in one function: neighbors, UMAP (the embedding used for plotting) and Leiden (the clustering step). For the distinguishing genes, `get_marker_genes()` extracts differential expression (DE) markers. Finally, `save_results()` saves the model, the data and the plots. Because these are functions rather than command-line scripts, the analyst can call them inside a custom workflow.